The Sales plugin for Claude Cowork supports prospecting, crafting outreach, building deal strategy, preparing for calls, managing a pipeline and writing personalized messaging. It ships with the `/pipeline-review` skill and other forecast-hygiene skills, which are already structured to score opportunities and call out risk. These skills are meant as a starting point. Where an admin manages plugins, the Sales plugin may not be available yet.